**The effort level of an alias that isn't mapped to a Claude model**

Users can't adjust effort for an unrecognized model ID without `behavesAs`, but an administrator of Claude Desktop on third-party (3P) can still bound it. This is true for every provider from version 20.24353.0, and earlier for providers other than Amazon Bedrock and Google Cloud's Agent Platform. A cap is never exceeded. A cap alone also serves as the starting level, except that from 20.24353.0 a cap above High means starting at High. For the default model, a configured starting level is used, limited by the cap. The cap is `maxEffort` on the entry, and the starting level is `defaultModelEffort`.